The judge in a family law matter granted a continuance, so the hearing Priya logged last month now falls on a different day. She is also passing the case to a classmate. She wants the record corrected without losing track of what it said before.

In the legal-clinic plugin (anthropics/claude-for-legal), the /deadlines skill has an update mode for modifying an existing deadline by its id:

```
/deadlines --update [id]
```

Its common uses match her situation: a changed due date such as a court continuance, a changed owner after reassignment, and added notes. Each update writes a dated note inline in the entry. As a result, the history stays visible in the entry itself, and her classmate can later see when the entry was updated.